"Upgrade to a new release" is the starting procedure when a no-gap change to a Claude Enterprise MCP tunnel on Docker Compose involves new images. It sets the images and then hands you to the no-gap steps, where a second Compose project starts before the first one stops. For a config edit, step 1 of those steps is to edit the files in `config/`, and you can skip the edit if it is already done.